An admin token obtained at the terminal with the `ant` CLI does not last long, so Workload Identity Federation requests to the Claude Admin API that worked earlier may begin failing with 401. The fix has an order. Step one resets `ANTHROPIC_AUTH_TOKEN` from the output of `ant auth print-credentials --profile admin --access-token`. Step two applies only when the 401s persist: rerun the `ant auth login` command from your original sign-in, followed by the same export.